A junior protocol writer has been handed her first drug trial and has only four rules so far for who may enroll. She suspects that the list is too thin but does not know what is missing.

In Anthropic's anthropics/healthcare repository, the clinical-trial-protocol skill sets out a full structure. Its Step 2 tells Claude to write 10-15 numbered, detailed inclusion criteria, meaning the conditions a participant must meet to join, in Section 5.1 of the protocol. They cover diagnosis or disease, age, performance status, organ function and laboratory values, prior treatment, life expectancy if applicable, contraception, pregnancy testing, tissue or biomarker requirements if applicable, and consent and compliance. Claude then adds 3-5 criteria specific to the disease or intervention. The skill treats the study population as a critical section requiring detailed criteria, and the generated protocol remains preliminary and needs professional review.